A full disk stops a Zoom recording, and the Windows C++ template in the partner-built Zoom plugin (Anthropic's knowledge-work-plugins repository) logs that case, `Recording_DiskFull`, as an error with the message "Recording stopped - disk full". Four other recording states are logged as ordinary output: started (`Recording_Start`), stopped (`Recording_Stop`), paused (`Recording_Pause`) and connecting (`Recording_Connecting`). All five are `RecordingStatus` values handled by `onRecordingStatus` in the `MeetingRecordingCtrlEventListener` class, which begins:

```cpp
void MeetingRecordingCtrlEventListener::onRecordingStatus(RecordingStatus status) {
    switch (status) {
    case Recording_Start:
        std::cout << "Recording started" << std::endl;
        break;
```